`tool_info.type`, which says who runs or provides a tool in an Inference hooks tool call frame, may gain new values beyond `"platform"`, `"application"`, `"third_party"`, and `"client"`. A Claude Enterprise organization's AI security server, the service that answers Anthropic with allow or deny, should respond to an unrecognized value with a verdict and not an error. It also shouldn't expect any other `tool_info` field to accompany that value.